A bundle in Claude Tag can hold connectors and repositories alongside a federated connection. In a channel with guests or in Slack Connect, where Claude can use that connection, the guests and the other company's people can have Claude use the bundle's other connectors and repositories too. They can also have Claude repeat the instructions it follows there. Attach a bundle that holds only what they may use, and include in the instructions only what they may know.